To get a calibration prep document from Anthropic's human-resources plugin, a user types `/performance-review calibration`. For a manager review template about one particular person, the form is `/performance-review manager [employee]`, and for a self-assessment template it is `/performance-review self-assessment`. These are the three modes of the `performance-review` skill in the anthropics/knowledge-work-plugins repository. Should a request specify none of them, Claude is told by the skill to ask which type of review is wanted.